A technical writer, Noor, has Claude update documentation in a GitHub repository through Cowork. Cloning and pulling succeed, but the edits won't go back up.

In a Cowork task, `github.com` is download-only when reachable. Over HTTPS, `git clone`, `git fetch` and `git pull` work. Blocked are `git push`, other uploads, Git LFS and SSH remotes (`git@github.com:`). The restriction is lifted when **Which sites to allow** is **Any website** (individual plans) or **Domain allowlist** is **All domains** (Team and Enterprise). Claude Desktop also doesn't block uploads to GitHub when an organization deploys it with its own model provider.

Noor asks Claude to edit in a folder connected to the task, then reviews, commits and pushes from a terminal on her own computer. The download-only rule isn't a security boundary and shouldn't be the only thing relied on to keep data inside the virtual machine where shell commands run.